A salesperson who plans to share a territory project with teammates (possible on Team and Enterprise plans) needs to check one setting while creating it in Claude: the Project coordinator switch, which must be off if it is shown. That check comes at the naming step, after opening Projects and clicking New project, and before clicking Create project. Files and instructions are added once the project exists.